**Is the Safety Case deadline 28 days?**

*I saw a flagged message with `content_expires_at` four weeks out, so I told my team we have about a month to reply. Right?*

No, those are two separate clocks. `content_expires_at` tells you when a flagged message expires, which is at most 28 days after that message's own `created_at`. The reply deadline is much shorter: 7 calendar days, counted from the `created_at` of the Safety Case itself.

Within that week, use the beta Safety Cases API to send one respond request that tells Anthropic what your investigation found. Because that request closes the Safety Case and the response can't be edited afterward, schedule the review so that it finishes before the deadline.